**Double-encoding Zoom meeting UUIDs**

A Zoom meeting UUID identifies one meeting instance and goes into REST API paths such as `/v2/past_meetings/{uuid}`. The Zoom Plugin's API Architecture reference says that a UUID beginning with `/` or containing `//` must be double URL-encoded, while its example code encodes any other UUID once. For the example UUID, the double-encoded form is the required one:

```
UUID:          /abcABC123==
Single encode: %2FabcABC123%3D%3D
Double encode: %252FabcABC123%253D%253D
```